**Q: How did Palo Alto Networks decide where in the development process to apply AI first?**

It measured before it shopped. The Claude Platform case study says that, before evaluating AI solutions, the Palo Alto Networks engineering team mapped the entire software delivery process to see where developers spent their time and where errors were most likely. Developers spent 30-35% of their time in initial development, and the most critical issues also emerged in that phase. The team therefore focused its AI implementation on the early development stages. Gunjan Patel, Director of Engineering at Palo Alto Networks, gave the reasoning: "If a bug is found later, that's what costs money and reputation and customers are not happy."